# Worked example: what a leaked Console Admin API key can do

Consider a Claude Console organization whose provisioning script authenticates to the Admin API with a Console Admin API key. The admins never changed their security settings, so they assume that keys can't perform sensitive actions, the requests that change access, weaken protections, or move data.

That assumption may be wrong. The organization could be one of those where Anthropic enabled **Allow API keys to perform sensitive actions** to avoid breaking existing scripts. Suppose it is, and suppose the key leaks.

With the setting on, the finder of the key can perform sensitive actions too. One move open to them is inviting themselves with the admin role through the invite request:

```
POST https://api.anthropic.com/v1/organizations/invites
```

The team later notices the leak and deletes the key. That step doesn't undo the damage, because deleting the key doesn't remove the person who invited themselves as an admin.

Had the setting been off, the same request sent with an API key would have returned a 403 with `api_key_sensitive_actions_disabled` in `error.details.error_code`.

To see the setting's actual state, the admins open the Security page in the Claude Console. To trace changes to it, they consult the Activity Feed of the Compliance API, which logs each one as an `api_key_sensitive_actions_enabled` update within `claude_organization_settings_updated`. Once the provisioning script and every other tool can work without the exception, they switch it off.